**I'm moving existing Messages API request bodies into Claude batches. What do I have to strip out first?**

A request sent through the Claude Message Batches API, the asynchronous bulk endpoint at `POST /v1/messages/batches`, can't set any of these:

- `stream`
- `speed`
- `fallbacks`
- `max_tokens: 0`

Async tools are off the table as well. That means no wait tool, and no `status` field on a `tool_result` block. Go through your request builder for those items before reusing it for batches. The restriction on async tools is not a ban on tools in general: most Messages API features, among them vision, tools and caching, work in a batch request.